A plumbing-dispatch company's developer has the ID of an agent's saved notes and the IDs of two finished conversations, and needs one Python call that hands all three to Claude for tidying. In Claude Managed Agents that job is a dream, a research-preview feature that rebuilds a memory store using past session transcripts.

Call `client.beta.dreams.create()` in the Python SDK. The `inputs` list holds two typed entries, one naming the memory store and one listing the sessions, and `model` picks a supported model:

```python
dream = client.beta.dreams.create(
    inputs=[
        {"type": "memory_store", "memory_store_id": store_id},
        {"type": "sessions", "session_ids": [session_a, session_b]},
    ],
    model="claude-opus-5-6",
)
print(dream.id)  # drm_01...
```

No `instructions` string appears here because it is optional. The developer can add one to steer what gets emphasized.